**Q: A colleague told me that Anthropic trains its models on whatever code our engineers run through Claude Code on our Team plan. True?**

No. On Team, Enterprise, Claude API, and cloud provider plans, Anthropic doesn't train models on your code or your prompts, and your Team plan is on that list. Training is a separate question from retention, though. The API provider you choose for Claude Code, meaning the service it authenticates with and bills through, determines your retention and compliance posture. An organization on Claude for Teams and one on Amazon Bedrock both fall under the no-training commitment, but each looks to its own provider for retention and compliance. Claude Code's data usage policy explains what Anthropic collects and how long it's retained.